**Q: I'm new to this provider. If I look up a Managed Agents agent, what kinds of tool entries will I find on it?**

You will find three kinds. The Anthropic Terraform provider, in public beta, reads a Claude Managed Agents agent through the `anthropic_beta_agent` data source, and that data source has a read-only Attributes List called `tools`. The nested schema for `tools` has three variants, each of type Attributes:

- `agent_toolset_20260401`
- `custom`
- `mcp_toolset`

All three are read-only in the data source. The `agent_toolset_20260401` variant is the one that holds per-tool configuration for tools such as `bash`, `edit` and `glob`.